**How fast-growing directory servers are flagged**

A published Claude directory server can stand out for growth as well as for its overall position. The count that matters is the one behind Directory rank, namely distinct Claude accounts sending any MCP message over 30 days, which is not limited to accounts that made tool calls. When a server's recent growth in that count places it among the top 10, the developer portal's beta metrics give it the Trending tag.